A Claude reply with an opening `<code>` tag and no closing `</code>` tag yields `None` as its code, exactly like a reply with no tags at all. In both cases the whole stripped reply is returned as prose. One tag is not enough, because the check requires both:

```python
def extract_code_and_response(response):
    start_tag = "<code>"
    end_tag = "</code>"
    start_index = response.find(start_tag)
    end_index = response.find(end_tag)
    if start_index != -1 and end_index != -1:
        code = response[start_index + len(start_tag) : end_index].strip()
        non_code_response = response[:start_index].strip()
        return code, non_code_response
    else:
        return None, response.strip()
```

This fallback is the `else` branch of `extract_code_and_response`, a Python helper in the Claude Cookbook's "Using Haiku as a sub-agent", published March 13, 2024.